**Q: We've only run analysis on a few of our bracket variants so far. I assume `trade-study-report` estimates scores for the rest from the ones we did?**

It does not estimate them. The variant manifest contract in the claude-for-manufacturing plugin gives each variant row an optional `analysis_results` field, which holds what an analysis tool or a person returned for that variant. When results are present on only some rows, `trade-study-report` scores what is analyzed, reports the gap per option and never imputes a score. A different rule applies when `analysis_results` is absent on every row: the skill scores on judgment and marks the study judgment-based rather than analysis-based.